**Q: If I type /tax-prep in Anthropic's small-business plugin with no options, I assume Claude interviews me about what I need before it starts?**

No, the tax-prep skill tells Claude not to run a discovery interview, because the owner has already typed /tax-prep. Step 0 is a short confirmation instead. If `--mode` (the argument that selects `quarterly`, `1099` or `both`) was not given, Claude is to state the mode it inferred from the date in one line and let you redirect. The skill's own example reads: "It's late January, so I'll prepare both the Q4 estimate and your 1099 list. Want something different?"